**I maintain a command-line tool and wrote a Claude Code plugin for it. How do I get the plugin onto people's machines when they install my tool?**

Publish the plugin in a marketplace first. A marketplace is a JSON catalog that lists plugins and says where to fetch each one. After that, your CLI's or SDK's installer can run the two commands that a user needs, or its post-install message can print them for the user to run. The order matters, because the marketplace has to be added before the plugin is installed from it:

```bash
claude plugin marketplace add <source>
claude plugin install <name>@<marketplace>
```

Here `<source>` says where your marketplace lives, `<name>` is the plugin's name, and `<marketplace>` is the marketplace's name.